**Q: Can the Claude Security plugin in Claude Code check just my branch before I merge?**

Yes. When your branch has commits that its base doesn't have, the `/claude-security` menu offers to scan only that diff. This job is called a change scan, and it needs Git, since it doesn't support other version control systems.

Prepare the branch first. Commit the edits that you want scanned, then stash everything else from your shell:

```bash
git stash -u
```

After that, run `/claude-security` at the Claude Code prompt and pick the option to scan your changes. If you would rather have your uncommitted work examined as it stands, run a full scan instead, because a full scan reads the working tree.